**Q: I copied standard Python samples for handling truncation and paused turns. One of our Claude endpoints uses that beta where a turn can be resumed. Do the samples carry over?**

Not for those cases. The feature is Resumable Messages, a beta in the Claude Messages API under which a single turn can span several requests. Once a request enables it, the standard steps and samples give way to the Resumable Messages steps for five `stop_reason` values:

- `max_tokens`
- `tool_use`
- `pause_turn`
- `refusal`
- `model_context_window_exceeded`

Such requests can also end with the beta value `server_timeout`. Treat that output as truncated, and resume the turn if `stop_details.resumption` has the type `available`.